Dana has ten minutes at an all-hands meeting to explain why the company is investing in AI coding tools. Some of her developers assume this is just another editor plugin, and she needs a short way to say what changes about their job.

Anthropic's guide "Scaling agentic coding across your organization" (insights as of August 2025) supplies a compact framing. It argues that agentic coding represents a fundamental shift in how software is built, "from human-written to human-guided development." In that picture, people still direct the work, but their role moves from writing the software to guiding its development. The guide also calls agentic coding a team's "cognitive multiplier."

Dana can quote both phrases and attribute them to Anthropic as its argument. She should also mention the date, since the guide itself notes that agentic coding evolves rapidly and best practices continue to emerge.